**Q: I was told SEP-2468 forces every MCP authorization server to send `iss`. Is that right?**

Not quite; the obligation differs by side. SEP-2468, the Model Context Protocol (MCP) proposal created on 2026-03-25, makes it a MUST for clients to validate the issuer (`iss`) parameter when an authorization response provides it. For authorization servers that support MCP scenarios, sending `iss` is only a SHOULD. The proposal explains the asymmetry by noting that not every authorization server sends the issuer parameter. It also says future SEPs and releases may raise that SHOULD to a MUST. Because SEP-2468 is a Final, historical record that doesn't show later changes, look at the current MCP specification for the level that applies now.